# Version reference: Claude Desktop releases that matter for the Enterprise Admin Console

The Enterprise Admin Console hosts Claude Desktop 3P settings for an organization, and several of its behaviors depend on the app version installed on each device.

| Claude Desktop version | Behavior from that version on |
|---|---|
| 1.52386.0 | The **Gateway base URL**, **Bedrock base URL**, and **Vertex AI base URL** fields can use `localhost`, `127.0.0.1`, or `[::1]` over `https://` or `http://`. Every device needs this version. |
| 2.42304.0 | An expired Claude sign-in shows **Your sign-in has expired** or **Your session has expired**, plus a **Sign in again** button. |
| 19.9903.0 | Minimum for connecting through Claude Platform on AWS or Claude Models on Google Cloud (Anthropic managed). |
| 20.10192.0 | Switching Auto mode on or off, and turning on artifacts, Design, or Slides, needs no relaunch, as is the case for the token limit and the banner. The app also fetches the model catalog from Anthropic. |
| 20.24353.0 | More edits skip the relaunch, such as those to the organization's instructions, the allowed SSH hosts, and many managed MCP servers. |

Some rows carry conditions. The base URL fields, found on the **Connection** page, otherwise take an `https://` URL. A localhost address is appropriate only when every device runs a proxy or tunnel to the provider, because model requests go to whichever program answers there.

The two 19.9903.0 connections aren't used by Claude Code outside Claude Desktop, and the Claude for Microsoft 365 add-in can't connect through them.

A feature that you turn on still waits when another change needs a relaunch. The catalog fetch can't be turned off or pointed at a mirror, and console-managed apps older than 20.10192.0 never fetch the catalog.